Starting a fresh C++ project for a museum's remote-tour viewer, a hobbyist programmer wants to know which files to include so he can draw meeting video in his own window. The Windows Custom UI example for the Zoom Meeting SDK, from the Zoom plugin in anthropics/knowledge-work-plugins, requires four headers from `customized_ui/`, each supplying one part of Custom UI mode: the manager's creation function, the manager, the video container with its elements, and the share render for shared screens. The example also includes `windows.h`, `cstdint`, `zoom_sdk.h` and `meeting_service_interface.h`.

```cpp
#include <windows.h>
#include <cstdint>
#include <zoom_sdk.h>
#include <customized_ui/zoom_customized_ui.h>          // CreateCustomizedUIMgr()
#include <customized_ui/customized_ui_mgr.h>           // ICustomizedUIMgr, ICustomizedUIMgrEvent
#include <customized_ui/customized_video_container.h>   // ICustomizedVideoContainer, elements
#include <customized_ui/customized_share_render.h>      // ICustomizedShareRender
#include <meeting_service_interface.h>
```

The example's required list ends with two more headers from `meeting_service_components/`, for audio and participants.